**Team convention: catch order for Claude API calls in five languages**

Our repositories call the Claude API through the Anthropic TypeScript, Ruby, PHP, Java and C# SDKs. Reviewers compare each handler against the sequence for its language. Every sequence begins with the 404 class (for example, a bad model ID), continues with the 429 rate-limit class and finishes with a base class.

| SDK | Mechanism | Order |
|---|---|---|
| TypeScript | `instanceof` | `Anthropic.NotFoundError`, `RateLimitError`, `APIConnectionError`, `APIError` |
| Ruby | `rescue` | `Anthropic::Errors::NotFoundError`, `Anthropic::Errors::RateLimitError`, `Anthropic::Errors::APIStatusError` |
| PHP | `catch` | `NotFoundException`, `RateLimitException`, `APIStatusException` |
| Java | `catch` | `NotFoundException`, `RateLimitException`, `AnthropicServiceException` |
| C# | `catch` | `AnthropicNotFoundException`, `AnthropicRateLimitException`, `AnthropicApiException` |

**The final class differs everywhere.** PHP and Java share their first two names, so look at the last clause when code has been copied between them. PHP closes with `APIStatusException` and Java closes with `AnthropicServiceException`. Ruby ends on `APIStatusError`, and C# ends on `AnthropicApiException`.

**TypeScript has a fourth entry.** Its network class, `APIConnectionError`, inherits from `APIError`. An `instanceof Anthropic.APIError` test placed earlier would also match connection failures, so the connection check goes first. Reject any handler that reverses the two.

**Extra clauses are allowed.** An author who handles another category differently, such as statuses of 500 and above, adds a separate clause for it ahead of the base class.

**Out of scope.** The Go and Rust SDKs do not use this chain shape, and this convention does not cover them.